Each landscaping company that signs up for a job-quoting app connects its own Notion workspace, and the app's developer has been parking the tokens in a database table to hand to the agent later. On Claude Managed Agents that job belongs to a vault, a credential store that Anthropic manages on the developer's behalf.

Setup begins with two calls in the beta namespace of the Claude SDK, with arguments elided here:

```
client.beta.vaults.create(...)
client.beta.vaults.credentials.create(...)
```

The first makes the vault and the second adds a credential to it. How many vaults to make depends on the product's model: one per tenant or user, or a single shared one. Since every landscaping company brings its own login, one vault per company fits. Had all customers relied on the same service account, a shared vault would do. Sessions then reference the vault through `vault_ids`.